**Leaving a long Claude Code task running while you work elsewhere**

Someone who starts a lengthy job in the Claude Code CLI doesn't have to watch the terminal until it ends. Two moments call for attention: Claude has completed the task, or it has stopped at a permission prompt. If either happens when the user seems to be away from the terminal, Claude Code fires what is called a notification event. A desktop notification or a terminal bell is how that event reaches the person who has moved on to something else.